`multi_file_format=zip` is the query parameter on the Compliance API request that downloads a Claude Docs document's current text for a Claude Enterprise organization:

```
GET /v1/compliance/apps/code/artifacts/{artifact_id}/content?multi_file_format=zip
```

The response is a ZIP archive holding one Word (.docx) file for each tab that contains text. It leaves out comments, uploaded files, and edit history. Downloading Claude Docs through the Compliance API is in beta.